Retrying hasn't helped an engineer at a maker of chip-testing equipment. His script reads the labels on each claude.ai project, and one project returns `404` every time, although a colleague has it open on her laptop.

One explanation is protection with trusted devices. A project in claude.ai's new projects experience can be protected so that people use it only on a device that they registered as trusted. The project tag endpoints (beta, header `ce-project-tags-2026-10-09`) use an Admin API key, and that key isn't tied to a device. Requests for a protected project's tags get the same `404` error that a deleted project gives.

The project keeps its tags. His script should treat `404` as "deleted or protected" and leave its own records for that project in place, since no API shows which projects are protected.